**A starting course for developers who have only chatted with Claude**

A developer who has used Claude in a chat window, or has sent a handful of API calls and stalled there, may want a route to building Claude into an application. Claude Academy offers that route in roughly an hour and a half, with a single quiz. Earlier work with agents or LLMs isn't expected, and each lesson builds on the one before it. The course is called Claude Platform 101, and it starts from first principles such as what an API request contains.